**Some of our staff have personal Claude accounts. Can we stop them from hooking their work Gmail or Slack up to those?**

Yes, on the Claude Enterprise plan. Turn on the setting "Restrict verified-domain connectors to your enterprise." Connectors link a Claude account to an outside service. With the setting on, a Claude account outside your Enterprise organization can't connect a supported service, such as Gmail or Slack, using an email address on one of your verified domains. The goal is to keep company data from reaching personal Claude accounts through connectors.

Treat it as a safeguard against accidents, not as data loss prevention. It affects only new connection attempts, and it allows a connection when the service doesn't share the account's identity.